A Claude Tag Google Cloud identity connection, which lets Claude call Google Cloud APIs with a short-lived identity token, comes in two forms. In the first, Claude acts as the federated identity itself, and IAM roles are granted directly to that identity. In the second, Claude acts as a service account that the admin creates. The admin picks one of the two before starting the setup. Neither form stores a service account key in Claude.